**Q: In the Zoom plugin's raw video example, what happens inside `StartCapture`, especially if the subscription fails?**

`StartCapture`, in the Raw Video Capture example for the Zoom Video SDK on Windows, builds a per-user filename of the form `video_<username>.yuv`. It creates a `RawVideoCapture` delegate for that file and records it in the `m_captures` map. It then gets the `IZoomVideoSDKRawDataPipe` from `user->GetVideoPipe()` and, if the pipe exists, subscribes at 720p. The pipe is stored only when the result is `ZoomVideoSDKErrors_Success`. On any other result the capture object is deleted and removed from the map. With logging omitted:

```cpp
ZoomVideoSDKErrors err = pipe->subscribe(
    ZoomVideoSDKResolution_720P,
    capture
);

if (err == ZoomVideoSDKErrors_Success) {
    m_pipes[user] = pipe;
} else {
    delete capture;
    m_captures.erase(user);
}
```